About 20% more detail than a bare bullet is what lets the bottom line of a trial forecast be read by itself. It states the recommendation or risk, gives the key numbers and conditions supporting it, and says how confident the estimate is. Throughout the report the sequence is the same: the most decision-changing finding, then evidence, then caveats, in each section and subsection. Paragraphs holding no decision-relevant fact are cut. These priorities are written into the report style guide used by the clinical-trial-forecast skill from Anthropic.